A team that keeps its AWS region in profile configuration can build a Bedrock client on the `anthropic` Python SDK 1.x without passing `aws_region=` or setting `AWS_REGION`. The client avoids the `ValueError` that 1.x raises for a missing region, provided the chosen profile really has a region set. This works because `AnthropicBedrock` and `AsyncAnthropicBedrock` now include the `aws_profile` they receive in their region lookup, which is new relative to 0.x.